**Matching a job to a Claude Messages API tool**

Shell commands whose session state persists from one command to the next are requested through the bash tool. Python or Bash that should run inside a sandboxed container goes to the code execution tool. Viewing, creating and changing text files is covered by the Anthropic-defined text editor tool. Information that Claude must retain across conversations lives in a directory of memory files, reached through the memory tool. A developer who wants to write only the storage layer for that memory, leaving the interface and tool-use loop to the SDK, uses the memory tool helpers.